A developer at a game studio needs his configuration to keep pointing at one particular access role for a long time, and he is tempted to save its readable name because it is easy to recognize. The Anthropic Terraform provider, which is in public beta, advises a different choice. In its `anthropic_beta_rbac_roles` data source, `display_name` is the name of the RBAC Role, and for a built-in role it is Anthropic's name for the access that the role grants. Anthropic may change this name, so a saved name could stop matching. To keep a lasting reference to a role, he should store its `id`.

```hcl
data "anthropic_beta_rbac_roles" "all" {}

output "role_names_by_id" {
  value = { for r in data.anthropic_beta_rbac_roles.all.items : r.id => r.display_name }
}
```

This output lists each name under its `id`, which shows him the value to store.